The `cold-start-interview` skill is the setup interview of the product-legal (Product Counsel) plugin in Anthropic's GitHub repository anthropics/claude-for-legal. Its Part 0 closes with a question about the user's practice setting. The options are solo / small firm (no hierarchy), midsize / large firm, in-house, government / legal aid / clinic, and a practice that fits none of these. The skill instructs Claude to record the answer under the `## Who's using this` heading of the practice profile, the configuration that the interview writes for the plugin.